Tired of opening each session with ten minutes of background, a microbiologist wants Claude to already know her organisms, her goals and how she likes results presented. She has put off organizing it because she cannot decide on the perfect layout.

She can ask Claude to set up a folder structure that it has read and write access to, beginning with a request for location options:

```
My goal is to ensure you have the context you need about my work, my goals, my preferences, etc. without me having to tell you every time. I would like to set this up as a folder structure that you have read and write access to. First, give me three different options for where we can create this folder.
```

She then asks clarifying questions and continues the conversation until Claude has set up the folders. The layout need not be exactly right at first, because it is very easy to change later.